After two weeks of trying a Claude plugin for drafting lesson plans, a high school chemistry teacher decides it doesn't suit how she teaches. She has simply been ignoring it, but it still sits among her plugins and she wants it gone.

A plugin in Claude is a bundle of skills, MCP connectors, commands and agents saved to an account, and taking it off the account is done from its own menu. She goes to her plugins list at claude.ai/customize/plugins/yours, which is also reachable through **Settings > Plugins**, and follows three steps:

1. Open the plugin.
2. Open its menu.
3. Select **Remove**.

This removes the plugin from her Claude account. It can't be done for a plugin that a Team or Enterprise organization has set as required, because a required plugin can't be removed.